**`blocked_domains` and `allowed_domains` include subdomains**

`blocked_domains` and `allowed_domains`, the per-tool lists for `web_search` and `web_fetch` in Claude Managed Agents (beta header `managed-agents-2026-04-01`), match the listed host plus everything beneath it. Letter case is ignored when hostnames are compared.

| Listed domain | Host | Covered |
| --- | --- | --- |
| `example.com` | `docs.example.com` | yes |
| `docs.example.com` | `example.com` | no |
| `docs.example.com` | `api.example.com` | no |

Matching runs downward only, so a subdomain reaches neither its parent nor its siblings.